**I run sales ops and spend half my week editing records one by one. My understanding is that the Zoho CRM connector lets Claude do bulk changes and handle linked records too. Is that accurate?**

That matches the connector's listing in the Claude marketplace. Under record management, the Zoho CRM connector lets Claude create, read, update, and delete records in any module. Bulk operations are included, so a change does not have to be requested one record at a time. Claude can also work with related records, and the listing's example is the contacts and deals that sit under an account. Two conditions apply: each action follows your Zoho CRM role and permissions, and the calls count toward your Zoho CRM API credits.